Tomás, a data analyst, moved a folder of survey exports into a new parent folder on his Mac, then watched Claude Desktop and waited for it to say something. Nothing happened, and he assumed the app hadn't noticed.

The move alone doesn't bring up the question. On macOS 14 or later, Claude Desktop can ask whether to keep a renamed or moved folder connected to a cloud session, and it does so when Claude next runs a shell command in a session that uses the folder. Tomás will see it once he gives Claude work in that session that leads to a command.

The trigger differs where an organization hosts sessions on its own servers. There the prompt appears when Claude can't list, read, or save files in the folder. In either setup, it doesn't appear while the Claude Desktop window is minimized.